**Looked inside `usage` for context editing stats on a Claude API response and found none. Wrong place?**

Wrong place. The report lives in a separate field named `context_management`, whose `applied_edits` array lists the edits made to your request with statistics on what was cleared. In a non-streaming response, it sits at the top level of the message object, as a sibling of `content` and `usage`:

```json
{
  "type": "message",
  "role": "assistant",
  "content": [],
  "usage": {},
  "context_management": {"applied_edits": []}
}
```

The values above are emptied to show the layout. For a streaming response, look in the final `message_delta` event, which carries the same `context_management.applied_edits` path. Context editing, which clears old tool results and thinking blocks on the server, is in beta under the header `context-management-2025-06-27`.